# Worked example: cleaning the notes of a Claude Fable 5.2 agent

Several Claude Fable 5.2 agents share a notes file and have begun asking for approval on routine work. The file holds lines gathered over past sessions:

```text
never retry
stop and review at the first error
never delete files
act more freely
```

Memory, notes, and instruction files can accumulate cautious rules like these, and Claude Fable 5.2 may follow them closely enough to request approvals it doesn't need. Anthropic's early testing found the pattern mostly in setups with several cooperating agents. Each line gets a different treatment.

**"never retry"** has stopped being relevant for this team, yet the model keeps obeying it. Delete it.

**"stop and review at the first error"** is a stopping condition that can halt autonomous work. Drop it if it isn't needed, or narrow it to the cases that matter.

**"never delete files"** is read by Claude Fable 5.2 as having no exceptions, as is any instruction containing "never". The team wants the model to stay responsible for deletions, so the line becomes a request for approval.

**"act more freely"** is too vague. Replace it with a list of the routine steps that need no sign-off.

The revised file, with this team's own routine steps:

```text
ask for approval before deleting files
steps that need no approval: running tests, reading logs
```

The team applies the new notes to new conversations only. It also retains its own confirmation step for risky or irreversible actions, independent of what the notes say.